"Where you see it in the wild" and "where you hear what's new" were the two phrases Anthropic used to tell its events apart. Hearing what's new was the role it assigned to Code with Claude. Seeing it in the wild was the role of the second event for independent developers and early-stage founders, held in London on 20 May 2026 as Code with Claude London: Extended.